Hypothetical performance (backtests, projections, targets) changes the advertisement test in the Claude for Financial Advisors SEC compliance checklist, which reflects the rules as of July 2026. A communication offering advisory services that includes it counts as an advertisement under Rule 206(4)-1, the Marketing Rule, even when only one person receives it. The checklist gives two exceptions: the communication responds to an unsolicited request for that hypothetical performance, or it goes to a private fund investor in a one-on-one.